A clinic receptionist with some coding experience generates a weekly schedule grid in Word and wants even columns, visible lines and uniform padding. For tables in the `docx` JavaScript library, the resume-generator demo's `docx-js.md` tutorial (anthropics/claude-agent-sdk-demos) gives four rules. Set both a `columnWidths` array and individual cell widths, for compatibility. Apply borders to cells, not the table. Set margins at table level for consistent padding without repeating them per cell. Give every cell at least one Paragraph.

```javascript
const tableBorder = { style: BorderStyle.SINGLE, size: 1, color: "CCCCCC" };
const cellBorders = { top: tableBorder, bottom: tableBorder, left: tableBorder, right: tableBorder };

new Table({
  columnWidths: [4680, 4680],
  margins: { top: 100, bottom: 100, left: 180, right: 180 },
  rows: [new TableRow({ children: [
    new TableCell({ borders: cellBorders, width: { size: 4680, type: WidthType.DXA },
      children: [new Paragraph({ children: [new TextRun("Regular data")] })] }),
    new TableCell({ borders: cellBorders, width: { size: 4680, type: WidthType.DXA },
      children: [new Paragraph({ children: [new TextRun("Regular data")] })] })
  ] })]
})
```

Widths are in DXA, where 1440 is 1 inch.